**Q: My plan is to save the Datadog connector in Claude Tag now and switch it on for one team's channel later. New connectors start off disabled, don't they?**

They don't in this case. The first credential you add for a service such as Datadog from the **Claude's connectors** tab goes live in every workspace and channel as soon as you save it. If you click **Connect** now, Claude can use Datadog everywhere right away. To give the connector a narrower reach, work out where it should apply and deal with that before you save it.